**Our bucket was never attached to anything, so I assumed the Claude API would always delete it straight away. Is that right?**

Not always. The Claude API's beta External Storage delete endpoint, `DELETE /v1/organizations/external_storage/{external_storage_id}`, does remove storage at once when it is pending configuration, available, or active but never attached. There is one exception: an Enterprise Frontier Safeguards workspace policy may list the bucket as allowed storage. While such a policy lists it, the External Storage (a bucket registered from your organization's own cloud account) can't be deleted, and the request fails with HTTP 400 and the error code `external_storage_in_workspace_policy`.